# Troubleshooting: the save succeeded, but Anthropic can't write to a reselected EFS bucket

**Applies to:** Enterprise Frontier Safeguards (EFS, in beta) with a customer-owned Amazon S3 bucket whose IAM roles came from CloudFormation.

## Symptom

A bucket showed as **Draining**, which means that a workspace used it earlier and none uses it now. Someone deleted the bucket's CloudFormation stack, later selected the bucket for a workspace again, and the save went through. Anthropic can't write to the bucket.

## Cause

Deleting the stack is how you remove Anthropic's access in a CloudFormation setup. Your deploy command shows the stack's name, either `anthropic-storage-<RoleDigest>` or, for fixed role names, `anthropic-storage-<organization ID>`. The bucket and its key survive the deletion, but the IAM roles don't.

A successful save doesn't show that access works. Anthropic doesn't check a **Draining** bucket before the save in two cases:

- You use Claude Platform on AWS.
- Your roles have fixed names.

## What won't fix it

Redeploying the CloudFormation template doesn't bring Anthropic's access back.

## What to do

Contact your Anthropic account team. If Anthropic can't write to the bucket for more than about an hour, tell them at once, and again when the bucket works.

## Prevention

- After the roles are removed, leave the bucket unselected until they are back. With CloudFormation, contact your Anthropic account team before you select it.
- On Claude Platform on AWS, don't wait for **Draining** to finish. A bucket that has been taken off every workspace keeps that status there, so plan to retain the bucket along with Anthropic's access.